**Security bulletin: a message offers a "new" Anthropic client ID for Azure CMEK**

*Scenario.* While you configure a customer-managed encryption key (CMEK) for Claude in Azure Key Vault, a chat message or email supplies an application ID to authorize.

*Response.* Don't use it. Exactly one Anthropic identity is valid for this setup, a multitenant application:

* Name: `anthropic-cmek-client-us`
* Client ID: `8635ae1a-3e5d-44e8-a4ed-e0f614466f87`

A client ID or name that arrives by email or chat is never a substitute. The application gets its service principal (its identity inside your Entra tenant) from this command:

```bash
az ad sp create --id 8635ae1a-3e5d-44e8-a4ed-e0f614466f87
```

*Seeing what is already in the tenant.* In the Azure portal, go to **Microsoft Entra ID > Enterprise applications**, clear the application-type filter that is applied by default, and search for `anthropic-cmek-client-us`. An "already exists" error from the create command isn't a blocker: portal users move on to the next step, and Azure CLI users fetch the principal's `id` instead:

```bash
az ad sp show --id 8635ae1a-3e5d-44e8-a4ed-e0f614466f87 --query id -o tsv
```

*What the real application gets.* It asks for no Microsoft Graph permissions. You give it the **Key Vault Crypto Service Encryption User** role, which covers reading your key's metadata and using the key to wrap and unwrap other keys. Make that assignment on the key's own **Access control (IAM)** tab rather than on the vault.

*Keeping a record.* Anthropic's operations on the key are auditable only when the vault has a diagnostic setting for the `AuditEvent` log category. With no such setting there is no trail, so create it before you start the setup.